Fixed fleet and on-demand runners are the two scaling approaches for Claude Code self-hosted environments, a public beta for Team and Enterprise plans that runs cloud sessions on runners you deploy in your network. A fixed fleet is a static set of runner replicas, scaled on the Prometheus metrics that each runner serves. On-demand runners are booted one per queued session. Under either approach, the operator's orchestrator decides when runners are added or removed.